`https://claude.ai/code/...` universal links can open three Claude Code destinations: the new-session composer, an existing session, or the new-session composer prefilled with a GitHub repository, a branch and prompt text such as "Fix the failing test." On iOS and Android, the operating system opens the Claude mobile app if it is installed, and the link opens in the browser if not. The account needs Claude Code access.